Claude Design does not require users to wait for a finished result before prompting new changes or tasks. They can queue up multiple messages at once, or keep talking while Claude is still working on the previous turn. Nate Parrott, a product designer at Anthropic, closes his July 24, 2026 list of ten best practices for the beta product with this point, titled "Keep working alongside Claude."